Two questions settle whether a bedrock-runtime integration with a supported model, for example Claude Haiku 5.5, can continue an interrupted response in a follow-up request. First, does it call InvokeModel? If it calls Converse, the answer is no. Second, does it run in AWS GovCloud? If so, the answer is also no. InvokeModel outside GovCloud is the only combination in which Amazon Bedrock (bedrock-runtime) offers Resumable Messages, the Messages API beta that pauses a turn and returns a resumption token.